A courier company's Claude chatbot looks up a delivery and then recites everything it found. A customer who asked only "Has my parcel left the depot?" gets the status along with the recipient's full name, phone number and street address. The developer wants a clear rule for what belongs in a reply.

Anthropic's recommended guardrails for a customer support chatbot include removing personally identifiable information (PII). The default is to strip any PII out of responses. The exception is narrow: PII stays only when it is explicitly required and authorized, and both conditions must hold.

Applied to the parcel question, the status is all the customer needs, so the name, number and address are removed from the response. A detail that is required but not authorized is stripped too, as is one that is authorized but not required.